**`cannot_sign_out_managed_member`**

`cannot_sign_out_managed_member` is an error code that the Claude API's Sign Out User endpoint (`POST /v1/organizations/users/{user_id}/sign_out`) sends with HTTP status `403`. It means the member has the `managed` role and the API key or token in the request cannot sign them out. The error message says which keys and tokens can. The endpoint is in beta for Claude Enterprise organizations.